**Where to learn the lead-and-helpers pattern**

Readers who want to understand how a lead agent spawns helpers, exchanges messages with them through a hub and runs the agent loop should begin with the Claude Cookbook's Async multi-agent orchestration notebook. The same structure is reused by starter code that adds a shared clock and two latency incentives (a time-matters sentence, or a budget on the clock line) and is meant as a base for experiments of your own. That code is the Python notebook "Multi-agent teams under latency pressure and budgets".